**Q: To save tokens I'd like to delete an old text block from an early user message. No compaction involved. Will the Claude API accept it?**

Not when `prefix_mismatch_behavior`, the setting tied to prefix checks on thinking blocks, is `"error"`, going by Anthropic's test of November 9, 2026. That test ran on Claude Opus 5.5 and Claude Fable 5.2 through the Messages API, with adaptive thinking, `high` effort, no caching, one tool defined, and `tool_choice` set to `none`. In a conversation that had never been compacted, removing a text block from an earlier user turn got a 400 error. Two other edits failed the same way: adding a tool to `tools` and rewording the system prompt. One such conversation was run per model.